Priyanka runs the help desk at a logistics firm, and a dispatcher has sent her a one-line ticket: the company's shared tracking tool won't hook up to Claude Desktop. A screenshot alone tells her little, and she wants to know where the real error is written down.

When sign-in to a managed MCP server (a server that an administrator adds for the organization) fails, Claude Desktop reports it in one of two places: in the app itself, or in `main.log` in the logs directory on the user's device. Priyanka asks the dispatcher for both the on-screen message and that file. For failures caused by the network, she looks for the `[error]` line that contains the server's name and the word `failed`. An HTML block page from the network starts at that line, and an `Unexpected content type: text/html` message appears on it.